Leadership at a refugee employment nonprofit believes hardly anyone uses AI, yet Samuel, who administers the Claude account, keeps overhearing colleagues trade prompts. He is about to draft an AI use policy from leadership's assumptions. Before writing anything, the admin should run a three-question staff check-in, sent as an anonymous form, and give people 3-4 days to answer. On the Claude Team plan it goes to all staff; on Enterprise it goes through team leads. Leadership and staff usually see AI use differently, and a short check-in closes most of that gap. The answers also supply raw material, so the policy addresses staff's real questions in their own words. Samuel's organization is on Team, so he sends the form to everyone and drafts after the replies arrive.